**Q: To be safe, I've been pasting our org-wide @Claude instructions into every channel's instructions too. Good idea?**

The `config-guide` skill of Anthropic's claude-tag-troubleshoot plugin advises against it. Custom instructions are free text appended to Claude's system prompt, and a channel automatically inherits the org's text. Repeating that text at the channel level therefore only bloats the prompt. The skill's wording on this point is "Don't duplicate". It recommends keeping instructions scoped to where they belong, with universal conventions at the org level and channel-specific context at the channel level. Following that advice, you can remove the pasted org text from each channel and keep only what is particular to that channel.